**Self-test: turns and task budgets on the Claude API**

Assume an agent running `claude-sonnet-5-6` with a task budget, the beta feature (header `task-budgets-2026-03-13`) that gives Claude an advisory token allowance and a running countdown.

**1. A user asks for a log analysis. Your client makes six requests in total, and the last five return tool output. How many turns took place?**
One. A budget covers a single agentic turn, also called an agentic loop, which is everything Claude does in response to one user message carrying no tool results. Spanning several requests is normal for a turn.

**2. The fourth request holds a `tool_result` block plus a `text` block reading "Ignore the staging logs." Does Claude get a new budget?**
It does not. A message with `tool_result` blocks resolves tool calls belonging to the current turn, so that turn continues, with or without extra content alongside.

**3. Claude ends its turn because the budget ran out, and you send the message below. What happens?**

```json
{ "role": "user", "content": "Continue." }
```

No tool results are present, so a new turn begins with a fresh budget. Today the earlier turn's history is still counted by the countdown while it remains in the context.

**4. Your loop resends the full history and lowers `task_budget.remaining`, the optional carried-over remainder, after every request. What is the effect?**
Claude receives an under-reported budget. The countdown drops faster than it should, and Claude finishes sooner than the budget really permits. Set a generous budget and let the model self-regulate against the countdown instead of mirroring it in the client.